**I'm writing a parser. What fields come back when I read a Slack channel with `include_inherited` in the Claude Tag API?**

The beta Claude Tag API (Claude Enterprise only) returns an object of type `slack_channel`. It has an `id` beginning with `slch_`, a `slack` object holding Slack's `workspace_id` and `channel_id`, a `settings` object, and a `sources` object. An example `settings` value:

```json
{
  "enabled": false,
  "instructions": "Be brief.",
  "model": "claude-opus-5-6",
  "environment_id": null,
  "guest_policy": { "type": "restrict" },
  "reply_mode": null
}
```

`sources` uses those same six keys and records where each setting originates, for instance `"guest_policy": { "type": "default" }` for a built-in value. The response also carries `created_at` and `updated_at` timestamps.